An organization admin who wants an artifact to stay unlisted can lock it that way, and its owner is then unable to list it again. The people able to open the artifact are the same with or without the lock. Applying the lock and lifting it both show up in the Claude Compliance API (`GET /v1/compliance/activities`) under one activity type, `claude_artifact_listing_lock_updated`.